# Briefing: Tracking Screen-Share State in the Zoom Video SDK for Web

An app built on the Zoom Video SDK for Web (the `@zoom/videosdk` package) can follow screen sharing by listening to events on the client and by querying the media stream. The `ScreenShareManager` class, an example in the partner-built Zoom plugin in Anthropic's knowledge-work-plugins repository, does both.

**Events.** The main one is `active-share-change`, which reports that someone started or stopped sharing through `state` (`'Active'` or `'Inactive'`) and `userId`. The example registers four more:

- `share-content-change` fires when the shared content changes, for example when the user switches windows. The example reads `payload.userId`.
- `share-content-dimension-change` supplies `payload.width` and `payload.height`, which an app can use to resize its container.
- `share-privilege-change` supplies `payload.privilege`.
- `passively-stop-share` fires when the local user is forced to stop sharing, and its payload is the reason.

The last of these affects the app's own bookkeeping. `ScreenShareManager` keeps an `isSharing` flag for the local user, and it sets that flag back to false when a forced stop arrives:

```javascript
this.client.on('passively-stop-share', (payload) => {
  console.log('Forced to stop sharing. Reason:', payload);
  this.isSharing = false;
});
```

**Queries.** Two stream methods answer questions about sharers. `getShareUserList()` tells the app who is sharing at the moment, and `getActiveShareUserId()` gives the active sharer's user ID. The example class wraps each in a method of the same name:

```javascript
getShareUserList() {
  return this.stream.getShareUserList();
}

getActiveShareUserId() {
  return this.stream.getActiveShareUserId();
}
```